**Minimal eval in a preserved-thinking migration**

A minimal eval is what a project without any eval, test suite or outcome check builds during a preserved-thinking migration, the effort to stop editing conversation history on Claude models such as Claude Fable 5.1 that bind `thinking` blocks to it. It is needed only for the behavior-changing fixes: a new compaction scheme, dropping thinking at a boundary, and changing what Claude is told or trusts. Other work continues without it. The drop count already serves as a measurement, and any fix that removes a history edit is safe to propose.